Helper getters are handy in Java code but are not always tool inputs. Imagine a stock lookup tool with a `public` method that builds a cache key for the application's own use. When the Anthropic Java SDK derives the parameter schema from this class (through `addTool` on the beta `MessageCreateParams` builder), that getter should be left out. Marking it, or any `public` field, with `@JsonIgnore` removes it from the generated schema.

```java
static class GetStockLevel {

    public String sku;

    @JsonIgnore
    public String getCacheKey() {
        return "stock:" + sku;
    }
}
```